**I've never used a plugin before. If I add Zocdoc to Claude, what does the process actually look like? Do I get sent off to another website to finish?**

You stay in the chat the whole time, according to Zocdoc's listing in the Claude marketplace. The first step is telling Claude what care you are looking for. From there, the Zocdoc plugin lets you explore in-network doctors who accept new patients. You can compare those doctors using ratings from real patients and see which appointments are open. Booking happens instantly in the same conversation. The listing describes all of this as happening "without leaving your chat."